No option exists for choosing the storage-at-rest geography of a workspace on Claude Platform on AWS, although data residency is a stable feature on that platform. For Claude Managed Agents sessions running there, the value in effect is `"us"`. The non-configurable setting, which also decides where endpoint processing such as image transcoding and code execution takes place, is workspace geo.